**Paraphrased answers and the RAG guide's judge**

*Q: I assumed an automated grader needs a near word-for-word match. Won't my chattier answers all fail an eval like the one in the Claude Cookbook RAG guide?*

Exact matching isn't how that evaluation worked. In the recorded end-to-end run of the Retrieval Augmented Generation guide (July 2, 2024), the judge, Claude 3.5 Sonnet, compared each generated answer with a reference called the Correct Answer and graded on substance. Different phrasing, a different order and extra detail were all accepted, on two conditions: the answer contradicted nothing in the reference, and it left out no critical information. One answer on Claude's enterprise capabilities was more comprehensive than the reference and still passed, since every key point was present. Another explained embedding similarity in a different order and was also marked correct.